**Which Office add-in data Anthropic can see on AWS or Google Cloud**

Token counts, tool use and similar metadata are accessible to Anthropic, which uses them for analytic and product-improvement purposes. Prompts and outputs inside a customer's AWS or Google instance are not: Anthropic cannot reach that instance, and such content is neither used to train generative models nor put to other purposes. This split applies to the Claude for Microsoft 365 add-ins on both the direct and the gateway path, with collection following the terms of the platform in use, Amazon Bedrock or Google Cloud Vertex AI.